The `disabled` value of `state`, sent to the Claude API's beta Update Compliance Settings endpoint (`POST /v1/organizations/compliance_settings`), turns off both the Compliance API and the capture of organization activity events. Access Transparency events are an exception. They are still captured while the Compliance API is disabled, and the Compliance API activity feed returns them once it is enabled again. The request can be refused with a 400 error (`compliance_api_in_use`) if the organization has a feature that requires the Compliance API.

```json
{"state": {"type": "disabled"}}
```